**Q: Counting secrets for a Claude Managed Agents PR bot. It's all GitHub, so that's one credential to set up, right?**

Two. A job that mounts a repo and opens pull requests touches GitHub along two paths, and each is authenticated separately:

- **The repo mount.** The `github_repository` resource takes its own `authorization_token`.
- **The GitHub MCP server.** This is where `create_pull_request` lives. It needs a credential stored in a vault (the platform's credential store), added with `vaults.credentials.create()`. Use an existing vault or make one with `vaults.create()`.

Supplying the mount's token doesn't cover the MCP server, and the vault credential doesn't stand in for the mount's token. Collect both at session setup, and confirm each is present before the first run.